Claude Science is no longer a separate desktop program. The standalone Claude Science desktop app has closed, and the product has moved into Claude, where users turn it on. Anyone who worked in the old app can bring that work across by visiting https://claude.ai/move-claude-science, and a migration FAQ is also available for former users of the app.